"Lay the foundation" is the first part of The Enterprise AI Transformation Guide for Life Sciences, offered by Anthropic. It explains how to secure executive sponsorship, how to build cross-functional coalitions and how to address scientific skepticism directly. This part also includes governance frameworks that an organization's compliance and quality teams can sign off on before the first user logs in.